**Confirming that the requested Claude Code version installed**

After asking the Claude Code native installer for one exact release, whether from bash, Windows PowerShell, or Windows CMD, a quick check shows which version landed on the machine. The expected output repeats the number that was passed to the installer, so a request for 2.1.89 should produce `2.1.89 (Claude Code)`. The command that prints this line is:

```bash
claude --version
```